# Design note: prompt cache layout for a long-running claims agent

**Context.** The agent runs on the Claude API and makes many tool calls per claim. Its prompt has three layers: a policy manual that persists, context for the current claim, and a conversation history that grows. Prompt caching stores a processed prefix server-side, up to a marker called a breakpoint, so that later calls can reuse it.

**Decision 1: place breakpoints explicitly.** Auto caching offers a single breakpoint that slides along with the conversation. Our layers change at different speeds, and we want the manual to keep producing cache hits when the claim context beneath it is replaced. Explicit `cache_control` markers give that control, with a limit of four.

**Decision 2: mix cache lifetimes.** A cache entry can last five minutes, written at 1.25× the normal input rate, or one hour, written at 2×. Explicit breakpoints permit a different TTL (time to live) per layer, so the manual gets the 1-hour cache and the conversation history, which is ephemeral, gets the 5-minute one.

**Decision 3: respect the lookback limit.** From any breakpoint, the cache lookup scans back about 20 content blocks and no further. When the loop is busy it can append more than that between two calls, which is another case where markers that we position ourselves are useful.

**Decision 4: compact rarely.** Compaction rewrites earlier messages to shrink the history, and the cache is invalid from the first rewritten point forward. Doing it on every turn would defeat caching of the history layer, so pruning happens infrequently. On a model that runs a preserved thinking check, a rewrite additionally invalidates all later thinking blocks.